Omitting `refresh` from an `mcp_oauth` vault credential in Claude Managed Agents (beta) is the right choice when all you have is an access token with no refresh capability. The `refresh` block is what enables auto-refresh, so a credential without it is never renewed. It works until the access token expires, and at that point the agent loses access to the MCP server. Leave the block out entirely in this case.